`sdk.config()` is the call that initializes the Zoom Apps SDK in the Zoom plugin's Hello World Zoom App, where `sdk` holds `window.zoomSdk`. The example passes version `'0.16'` and four capabilities: `shareApp`, `getMeetingContext`, `getUserContext` and `openUrl`. The response has a `runningContext` field that tells where the app is running.

```javascript
const configResponse = await sdk.config({
  capabilities: [
    'shareApp',
    'getMeetingContext',
    'getUserContext',
    'openUrl'
  ],
  version: '0.16'
});

const context = configResponse.runningContext;
```